A game developer likes reviewing Claude Code's edits before they land, so he works in the mode where he approves things himself. The trouble is that he also gets asked about harmless commands that only look things up, over and over, and he has started clicking through without reading.

He is in Manual permission mode, and the `/fewer-permission-prompts` command is meant for when Manual asks too often. He runs it in the session:

```text
/fewer-permission-prompts
```

The command scans his recent transcripts for common read-only Bash and MCP calls and adds them to an allowlist in `.claude/settings.json`. That file belongs to the repo. If he commits it, the rules apply to everyone who works there, with the `allow` rules waiting until each person accepts the trust dialog for that folder.